**Legitimate access is not inspected by the proof**

What an agent does with access it legitimately holds is left uncovered. The contents of a permitted request, meaning its query string, headers and body, are not part of what gets proved. Once a connection is upgraded to WebSocket, NVIDIA OpenShell passes bytes through uninspected and records no more decisions. The guarantee is narrower: the policy allows nothing beyond its boundary. This is how the architecture document of openshell-policy, a Claude Managed Agents reference in claude-quickstarts, scopes its containment proof.